`Impersonated`, a class exported by `google-auth-library`, creates an impersonated credential that fits the `authClient` option of `AnthropicVertex`, the client in Anthropic's TypeScript/JavaScript package `@anthropic-ai/vertex-sdk` for Claude on Google Vertex AI. Its `sourceClient` comes from `GoogleAuth`, which the same library exports.

```js
import { AnthropicVertex } from '@anthropic-ai/vertex-sdk';
import { GoogleAuth, Impersonated } from 'google-auth-library';

const authClient = new Impersonated({
  sourceClient: await new GoogleAuth().getClient(),
  targetPrincipal: 'impersonated-account@projectID.iam.gserviceaccount.com',
  lifetime: 30,
  delegates: [],
  targetScopes: ['https://www.googleapis.com/auth/cloud-platform'],
});

const client = new AnthropicVertex({
  authClient,
  region: 'global',
  projectId: 'my-project-id',
});
```